Sending a plumber costs money, so a property manager's ticket-sorting agent must get a person's go-ahead first. Over the weekend nobody is watching, and the job sits frozen at the first such request. The basic loop for following dynamic workflow runs in Claude Managed Agents (beta) answers only custom tool calls whose `evaluated_permission` is `allow`. A call that pauses for confirmation, under `always_ask` or under `auto` with no determination, shows `ask` and waits indefinitely unless the client responds.

The remedy is an extra branch answering every `agent.tool_use`, `agent.mcp_tool_use` or `agent.custom_tool_use` event whose `evaluated_permission` is `ask`. On weekdays the branch can put the decision to the manager. When the process is unattended, it should deny. It must never approve every call just to keep things moving, since that would turn `always_ask` into always allow and send the plumber without anyone's consent.